So that teammates can see what needs attention, a team can have progress summarized, blockers surfaced, and project updates drafted. The Claude Marketplace listing for Linear describes these three tasks as something teams can do in Linear, the product development system for engineering, product, and design teams. The capability is headed "Keep everyone informed."